**Verifier, challenge, state: in Linked billing, which ones do I keep and what goes out with the authorization request?**

Store the PKCE code verifier and the `state` value on your back end, tied to the browser session and the customer's record. The verifier is a random secret that proves your back end started the approval.

The pushed authorization request for Linked billing, a Claude Platform OAuth beta feature, includes the `state` and a `code_challenge` derived from the verifier, with `code_challenge_method` set to `"S256"`. The challenge is the verifier's SHA-256 digest, URL-safe base64 encoded, with the `=` padding stripped. In Python:

```python
import base64, hashlib, secrets

code_verifier = secrets.token_urlsafe(64)
digest = hashlib.sha256(code_verifier.encode()).digest()
code_challenge = base64.urlsafe_b64encode(digest).rstrip(b"=").decode()
```

The verifier itself is sent later, in the code exchange.